Wen, a database administrator, keeps his team's handoff template on his desktop, last week's write-up among his downloads and the list of runbooks somewhere else again. He wants Claude Cowork to follow the template and save its results where the team expects them.

A working folder solves both problems. Wen drags the three files into one folder and points Cowork at it:

```
Platform / Oncall / 2026-W17
  handoff-template.md
  handoff-2026-W16.md
  runbook-index.md
```

These are the handoff template, last week's brief and the runbook index. Cowork reads the template from the folder, then writes the new on-call brief and the watch-list (the items the next on-call should keep an eye on) back to that same folder.